A bakery wholesaler is writing a handover note for the contractor who will inherit its ordering agent. The agent signs in to supplier tools for each shop owner, and the note should say where this setup can run and what happens to old conversations.

The sign-ins are stored in vaults, the Claude Managed Agents feature that holds one end user's credentials for reference at session creation. Vaults are in beta (header `managed-agents-2026-04-01`) on three platforms:

- Claude API
- Claude Platform on AWS
- Claude Models on Google Cloud (Anthropic managed)

On retention, the note should record two points. Vaults are not eligible for zero data retention (ZDR), with one exception: self-hosted Managed Agents under Legacy ZDR. Sessions are also stateful resources, so their transcripts persist until someone deletes them. If the contractor wants last season's conversations gone, deleting them is an explicit step.